The workshop is over, and Sofia, who taught it, still has a demo agent deployed on a serverless host. She won't need it again and wants to be sure no leftover resources show up on a bill.

Her demo is the Modal tier of the Claude Cookbook recipe "Hosting your agent", which hosts a Python Claude Agent SDK research agent. When nothing is calling it, Modal scales the sandbox to zero. For a finished project, the recipe includes a teardown script so that idle resources aren't billed:

```bash
python hosting/modal/teardown.py
```

It terminates the sandbox and deletes the `research-agent-sessions` volume, printing a line for each action. The Modal tier persists conversations in a volume mounted at `/data`, so Sofia should run the script only once she is done with those sessions.